**Q: If I upload an Excel export from TRES to the TRES Finance plugin for Claude Code, it works out which report it is by itself, doesn't it?**

It does. The `tres-report-analyzer` skill takes uploaded TRES Finance report exports in XLSX format and identifies the report type from the structure of the sheets. After that it runs targeted checks through a script, `scripts/analyze_report.py`, and summarizes the anomalies and action items that it finds. This skill works on a report you have already exported. Choosing which report to export for a given goal is handled by a different skill in the plugin, `tres-report-advisor`.